**Decision guide: setting up Claude Code for CI/CD deployment**

**How will the pipeline invoke Claude Code?** Either install the claude-code-action on the CI platform or use any runner that can call `claude -p`. Both need MCP servers for the deployment targets and a sandbox profile for agent jobs without standing production credentials.

**Which route to the model?** Use the API, or choose Amazon Bedrock, Microsoft Foundry or Vertex AI where traffic must stay on the organization's cloud agreement.

**How much autonomy does each environment get?** One PreToolUse hook, attached to the MCP `release` tools, settles this.

- In dev, the hook allows the release and nobody approves.
- In staging, the hook asks the engineer, or it allows a release from the pipeline on main, where the approved merge counts as approval.
- In production, the release manager approves through the change ticket, and a release is denied unless the hook allows it.

**Should `release` be on the production allowlist?** No. List only `status` and `rollback`, and run in `dontAsk` mode. The hook's allow then becomes the only path to a release, so production fails closed: a hook that doesn't run means a denied release. `rollback` remains listed because it is a pre-approved runbook.

**Does the runner carry managed settings?** If so, the configuration has to move.

- `allowManagedHooksOnly` requires the hook to be defined in the managed settings.
- `allowManagedMcpServersOnly` requires the servers to be on the managed allowlist.
- `allowManagedPermissionRulesOnly` makes Claude Code ignore `--allowedTools`, so the job's tools must be allowed in the managed settings.